**`--output-format raw` in the MCP Inspector CLI**

`--output-format raw` changes what the MCP Inspector CLI writes to the file named by `--output`. It writes the text of the result's text blocks, or the decoded bytes of a single image, audio or blob block. A tool that returns an image therefore saves as a viewable file. Only `tools/call` and `resources/read` have a raw form. In the example, `<server>` stands for the server target.

```bash
mcp-inspector --cli <server> --method tools/call --tool-name render_chart \
  --output chart.png --output-format raw
```